`"response_inclusion": "full"` is the default for Claude's web fetch tool. Under it, the Claude API response keeps fetch result blocks even when a completed code execution call in that same response has already consumed them. The alternative value, `"excluded"`, drops each nested pair of `server_tool_use` block and result block entirely. It is meant for agentic workflows that don't need the raw page content. The parameter requires `web_fetch_20260318` or later and is unavailable on Microsoft Foundry deployments hosted on Azure.